**Pressing Esc in Claude Code's `/config` menu throws away my changes, doesn't it? And where did the "setup issues" line at startup go?**

Esc used to revert, but Claude Code 2.1.183 changed that: Esc now saves your changes and closes the menu. In the same release, Enter and Space both came to change the selected setting. Keep this in mind if you relied on Esc as a cancel key.

The "setup issues" line under the logo was removed in 2.1.183 as well. To see configuration issues, run `/doctor` or use the `--debug` flag.